**Q: Code review question. A teammate's TypeScript pull request attaches a beta header to Claude file uploads and says the Files API can't be called without one. True?**

That was the old way. The Claude Files API is out of beta, and the header your teammate remembers, `files-api-2025-04-14`, is no longer needed. Current TypeScript code goes through `client.files` and sends no beta header:

```typescript
import Anthropic from "@anthropic-ai/sdk";

const client = new Anthropic();

for await (const f of client.files.list()) {
  console.log(`${f.id}: ${f.filename} (${f.size_bytes} bytes)`);
}
```

One condition applies: this needs version 0.119.0 or later of `@anthropic-ai/sdk`. Check which version the project has installed, and upgrade first if it is older than 0.119.0.